A service account on the Claude API is an identity and nothing more. Its abilities come from its workspace memberships and from the federation rules that target it. A token is limited by two settings at once: it receives only what the rule's `oauth_scope` allows and the account's `organization_role` also allows. In the Anthropic Terraform provider, `organization_role` is an optional argument of `anthropic_service_account` and defaults to `developer`.